An auction house tracks its uploaded sale catalogues in a hand-edited spreadsheet. Staff paste in an ID whenever the Java backend sends a catalogue to Claude, and nobody is sure the sheet still matches what was really uploaded or how to remove last season's catalogues.

The Claude Files API covers this housekeeping itself. In the Java SDK, `client.files()` offers four methods besides `upload`: `.list()`, `.retrieveMetadata(String fileId)`, `.download(String fileId)` and `.delete(String fileId)`. The last three take a file ID as a string, the same value that `id()` returns on the `FileMetadata` object from an upload.

```java
client.files().list();
client.files().retrieveMetadata(fileId);
client.files().download(fileId);
client.files().delete(fileId);
```

For the auction house, `.list()` replaces the spreadsheet and `.delete(...)` removes an old catalogue. The Files API is out of beta: these calls need no beta header on Java SDK 2.56.0 or later.